The **Access bundle** list in Claude Tag's **Connect an authorization server** dialog is where an admin picks the bundle for a connection, and it doesn't offer every bundle. It leaves out, for example, the **Organization** bundle and the bundles that Claude Tag makes for one channel, workspace or connector. A server that sits in one of those has to go into another bundle when it's removed and connected again. The move changes the `profile_id` in its tokens and can change where the connection applies.